# Code review: parsing an Inference hooks frame in Python

The method below belongs to a Python `BaseHTTPRequestHandler` subclass acting as an AI security server, the service that gives Anthropic allow or deny verdicts for Inference hooks (Claude Enterprise only). It logs each frame and allows it.

```python
def do_POST(self):
    frame = json.loads(self.rfile.read(4096))
    if frame["type"] not in ("prompt", "tool_call", "file"):
        raise ValueError("unknown event")
    user = frame["actor"]["email_address"].lower()
    print(user, len(frame["metadata"]))
    self.send_response(200)
    self.end_headers()
    self.wfile.write(b'{"action": "allow"}')
```

**Body read.** Transcripts can run to megabytes, so 4096 bytes truncates the JSON. Read all of it with `self.rfile.read(int(self.headers.get("Content-Length", 0)))`.

**Unknown events.** Raising on an unfamiliar `type` produces no verdict, and Anthropic waits for either a response or the verdict timeout. Handle unrecognized values gracefully. Also avoid depending on all three known kinds arriving, since an organization may get only some.

**User identity.** In a prompt frame, `actor` is the principal the request is attributed to, discriminated on its own `type` (`"user"`). Its `id`, `email_address`, and `groups` can each be null, so `.lower()` can crash. For tracking an account, `id` suits the job: it is a tagged value like `user_01AbCd...` that stays the same across that account's requests. It needs a null check too.

**Metadata.** Indexing `frame["metadata"]` fails when the field is missing. It is a reserved string-to-string map, empty today, and the server must work whether it is absent, present, or holding new keys. Drop the dependency.

**Response.** Status 200 and the allow body are right. Add `Content-Type: application/json` and `Content-Length` headers, and set `protocol_version = "HTTP/1.1"` on the class so the connection stays open between verdicts.